# Three Zoom Rivet failures compared: what has to agree with what

Many checks in "Rivet Common Issues", the troubleshooting guide of the `rivet-sdk` skill in the partner-built Zoom plugin (Anthropic's knowledge-work-plugins repository), ask whether two things agree. The table compares three of the guide's problems on that basis.

| Problem | Symptom | What must agree |
|---|---|---|
| Webhooks never reach handlers | `client.start()` succeeds, but no event callbacks fire | `webhooksSecretToken` with the app configuration; the ngrok forward with the receiver port |
| OAuth install/callback fails | Install page redirects fail or the callback errors | `installerOptions.redirectUri` with the Marketplace OAuth redirect, exactly; the receiver mode with User OAuth |
| Sample parity mismatch | Following a sample exactly still fails in one's own environment | Env key names with the project's standard; the sample README's assumptions with current TypeDoc signatures; the module's auth type |

Some checks go beyond matching. For webhooks, the ngrok forward has to be active as well as mapped to the right port. For OAuth, the `stateStore` value has to be configured and stable.

Authentication comes up in two rows, in different ways. In the OAuth row the question is whether the receiver mode supports User OAuth, and the guide names the Lambda receiver as a caveat there. In the sample row the question is whether the module's auth type is aligned, and the guide distinguishes three types: Client Credentials, User OAuth and S2S.